Say an agent needs a function from your own codebase, such as an inventory lookup. You describe it using JSON Schema, and your client remains the place where it executes. No request loop triggers that execution in Claude Managed Agents (beta); the trigger is the arrival of an `agent.custom_tool_use` event. Tools that are declared and run this way are called custom tools.